**Which Claude Cowork skill builds SOX testing workpapers?**

*Need sample selections and workpapers for SOX testing. Anything prebuilt?*

Use `/sox-testing`, a skill that ships with the Finance plugin for Claude Cowork. It generates three kinds of output: SOX sample selections, testing workpapers, and control assessments. The skill is already structured to list the controls to test and to build the testing workpapers, so you have a starting point without designing that structure yourself. You get it by adding the Finance plugin, which also includes other close and compliance skills. Where an admin manages plugins, the Finance plugin might not be available to you yet.